**Q: How do I control which revision of a helper agent my Claude Managed Agents lead calls? I want to hold it on a known-good one.**

Add `version` to its entry in `predefined_agents`, the list of already created agents in the `multiagent` block:

```python
{"type": "agent", "id": agent.id, "version": agent.version}
```

That Python entry pins the version you choose. Entries without `version` are pinned too, but the timing picks the version. Both `{"type": "agent", "id": agent.id}` and its shorthand, a bare string like `"agent_01J8XkN5uT3vHpLqRfWdY2"`, resolve to the helper's latest version when the lead is created or when an update sends the list. Resending an unversioned entry can therefore move you to a newer helper, so name the version to stay put.

This is the `multiagent_20261001` type (not on Amazon Bedrock) in the Managed Agents beta, header `managed-agents-2026-04-01`.